An owner who asks Anthropic's Small Business plugin for Word documents has that choice saved as `docx`, and one who wants Markdown files has it saved as `md`. The other permitted values for the output preference are `visual artifacts`, `notion`, `canva` and `best for skill`, which makes six in total. The instruction to store the answer verbatim as one of these strings comes from the plugin's brand-style skill.